**Creating an artifact in Claude Code**

An artifact (a live page published from a Claude Code session to claude.ai) comes about in one of two ways. Claude may publish one on its own when the output suits a page, or you can request one. A request can name the feature or simply describe the visual output in plain language. This prompt names it directly:

```text
Make an artifact that walks through this PR with the diff annotated inline.
```

No special syntax is needed beyond an ordinary prompt like this one.